After turning down a cost setting, the maintainer of a code-editor plugin notices that Claude Sonnet 5 renames the requested variable and stops, without volunteering nearby cleanups. Replies are quick, but the maintainer wonders what else changed.

The setting is the effort parameter, which trades capability for speed and cost. Claude Sonnet 5 respects effort levels strictly, particularly at the low end. At `low` and `medium`, it scopes its work to what was asked instead of going beyond the request. For a rename command, that is good for both latency and cost.

The caution concerns harder requests. On moderately complex tasks at `low` effort, Claude Sonnet 5 has some risk of under-thinking. If the plugin's bigger commands show shallow reasoning, raising effort to `high` or `xhigh` for them is the fix to try first.